Ticket agents at a ferry operator rely on an assistant with hundreds of booking and timetable functions. Its logs lump all failed lookups together, and the developer cannot tell a badly formed search from a holiday-weekend traffic spike. The assistant runs `claude-haiku-5-5` with the Claude API's tool search tool, which loads tool definitions only when Claude searches for them, and each failed search carries an `error_code` that separates the two.

`invalid_tool_input` means the search input itself was invalid. With `tool_search_tool_regex_20251119`, examples are a malformed regular expression or a pattern longer than the 200-character limit. `too_many_requests` means the rate limit for tool search operations was exceeded.

Both codes come back in an HTTP 200 response, in a `tool_search_tool_result` block whose content type is `tool_search_tool_result_error`. Grouping log lines by `content.error_code` gives the ferry team one count for bad input and another for rate limiting.